**Whole-turn size control for a tool loop that thinks between calls: which knob?**

Use a task budget. It gives Claude a target for the entire turn, which is the level you want to steer when interleaved thinking (reasoning between tool calls) adds rounds of thought across a loop. `max_tokens` works at a different level. In the Messages API it applies to each request separately, and a tool loop is made of many requests. If a Claude Sonnet 5.6 agent sends five requests with the same `max_tokens` value, that limit applies five separate times and sets no total for the loop. Treat `max_tokens` as a per-request limit, and treat the task budget as the target that Claude gets for the turn.